Redacting memory versions goes together with deleting the memory when a secret has been saved by accident in a Claude Managed Agents memory store (public beta). A memory is a text file in the store, and a memory version (`memver_...`) is the immutable snapshot made at each change to it. Cleanup takes both steps: delete the memory, and redact the versions that contain the secret. Afterward, such values belong in vault `environment_variable` credentials.